**Questions and answers: authenticating the Anthropic Java SDK**

*Must I set an API key before the client works?*
The client must have some credential, or the Claude API answers with a 401 error. That credential does not have to be one that you set by hand. `fromEnv()` can locate one from a CLI sign-in or from Workload Identity Federation, in which case the `apiKey` and `authToken` options can stay unset.

*I hold a secret and want to supply it in code. Which builder method takes it?*
That depends on the kind of secret. A Developer API key goes to `apiKey()`. An access token, such as one that Workload Identity Federation issues, goes to `authToken()`.

```java
// Developer API key
AnthropicClient client = AnthropicOkHttpClient.builder()
    .apiKey("my-anthropic-api-key")
    .build();
```

For an access token, call `.authToken(...)` with the token in place of the `.apiKey(...)` line.

*I changed `ANTHROPIC_API_KEY`, yet the application still uses the old key. Why?*
Look for the system property `anthropic.apiKey`. A system property takes precedence over the environment variable for the same option, so a value set there is the one used. The same ordering holds for `anthropic.authToken` over `ANTHROPIC_AUTH_TOKEN` and for `anthropic.baseUrl` over `ANTHROPIC_BASE_URL`.

*Since system properties win, should I pass the key with `-D`?*
No. For a credential set outside the code, use the environment variable. A `-D` flag puts the secret on the command line, which other users of the same computer might be able to read.